**`content_scan.reason` on plugins**

`content_scan.reason` is a plugin field that became an enum in version 2.21.0 of the Anthropic Python SDK (2026-12-14). Its values changed from kebab-case (words joined by hyphens) to snake_case (words joined by underscores), so `credential-exposure` became `credential_exposure`. Code that compares against the old strings stops matching, and no error is raised.

```python
content_scan.reason == "credential-exposure"  # no longer matches
content_scan.reason == "credential_exposure"  # current value
```